Subagents, the helpers Claude Code can delegate work to, pay off in four situations. They run independent pieces of work at the same time, so the whole task finishes sooner. They keep long output, like a full test run or a wide search, out of the main conversation, where it would otherwise ride along for the rest of the session. They provide a reviewer that hasn't seen how the code was written. And they let a task have fewer tools than the main session, as with a reviewer that can read but not edit.